**Q: I don't have a lawyer at all. Does Anthropic's corporate-legal plugin tell me where to find one?**

It does, if you tell the cold-start interview that you are a non-lawyer without regular attorney access. The skill has Claude point you to your professional regulator: the state bar in the US, the SRA or Bar Standards Board in England & Wales, the Law Society in Scotland, Northern Ireland, Ireland, Canada or Australia, or your jurisdiction's equivalent. It says most offer a lawyer referral service as the fastest starting point, and many offer free or low-cost initial consultations. For small businesses it mentions local law school clinics and equivalents like SCORE mentors in the US. For individuals it mentions legal aid organizations.